**My Code tab looks different from my colleague's. What am I missing?**

*New to Claude Desktop here. When I start a session, I pick where Claude runs above the text box, but she picks it underneath. Did I set something up wrong?*

Nothing is misconfigured; your app has the earlier layout of the Code tab. The giveaway is that a new session shows the environment, meaning where Claude runs, above the prompt box and not under it.

In that layout you choose the environment and any project folder or repository above the prompt box, then set the permission mode and the model in the row beneath it. Two things are absent from the earlier layout: the session details panel, and saved local and SSH environments.